**`claude auth login --enterprise` after a OneLogin email fix**

`claude auth login --enterprise` is the Claude Code CLI command that a person re-runs once a OneLogin email mismatch has been fixed, if Claude Code was affected. The mismatch occurs when SCIM provisioning and single sign-on send different emails, in Enterprise plans and Console organizations using SCIM.

```
claude auth login --enterprise
```

After running it, the person confirms that the email matches their provisioned seat.